**A backup list for the day you remove the stack**

Even the oldest session loses its files when self-hosted Claude Managed Agents is uninstalled from Kubernetes, so anything you want must be copied out beforehand. A team that plans to use its outside database again needs more than files. It has to save the database password, the encryption key, and any earlier keys held in `CMA_STORE__CREDENTIALS_ENCRYPTION_KEYS_RETIRING`. These values live in the Secrets `cma-server-db` and `cma-server-keys`, which go by other names if the server values file contains `earlierNames: true`.